**Is Anthropic's Bedrock library for JavaScript Node-only? We deploy to Cloudflare Workers and are experimenting with Bun.**

Both of those work, because the Anthropic SDK for AWS Bedrock (`@anthropic-ai/bedrock-sdk`) is not limited to Node. The supported runtimes are:

- Node.js 18 LTS or later, non-EOL (end-of-life) versions
- Deno v1.28.0 or higher
- Bun 1.0 or later
- Cloudflare Workers
- Vercel Edge Runtime
- Nitro v2.6 or greater
- Jest 28 or greater with the `"node"` environment

React Native and Jest's `"jsdom"` environment are not supported at this time. In non-Node environments where the default AWS credential provider chain isn't available, Vercel Edge Runtime being one example, the `AnthropicBedrock` client can take a custom credential resolver through `providerChainResolver`.